Security and isolation matter when Claude controls a desktop with mouse and keyboard, yet the environment still has to be viewable and open to interaction. Anthropic's computer use reference implementation meets both needs. Appropriate port mappings provide the viewing and interaction, while the isolation comes from placing the whole sandbox, from virtual display to agent loop, in a Docker container.